**I normally run two replicas of everything. Is that fine for `cma-dispatcher`, and what else does preflight verify about the dispatcher itself?**

Two replicas fail preflight. `cma-dispatcher` runs once per CMA environment per Kubernetes namespace, and the check requires its Deployment to have `replicas: 1` and strategy `Recreate`.

Preflight also confirms that `work/stats` succeeds with the environment key, and that the dispatcher's ServiceAccount is allowed each RBAC verb it needs, which it tests with SubjectAccessReviews. On the claim path (`-claim-mode sandbox_claim`), the ServiceAccount must additionally be able to create TokenReviews, since pods there authenticate with projected service-account tokens. On the direct path (`-claim-mode direct`), the RBAC check drops TokenReview.